Laying out a glossary by hand is unnecessary on a math worksheet built with Anthropic's `k12-lesson-differentiation` skill, because the renderer already arranges each term beside its meaning. Claude is therefore instructed never to write a table made of pipe characters inside a `text` field. The vocabulary is instead brought onto the page through a block that reads from the content shared by all three tiers:

```
from_shared: vocabulary
```